IG Group works in a highly regulated financial environment that spans multiple international markets. Its teams have to produce high-quality content in different languages, deal with complex regulatory requirements and react quickly when markets change. Anthropic's case study says the company adopted Claude for Work with four aims: an AI solution that understood financial context, better cross-team collaboration, faster content production and less dependence on external agencies.